**Second session as a reviewer (Claude Managed Agents, beta)**

A second session opened to review an agent's reply is a client-side second pass: application code that spends more model work to check an answer, vote on it or ask for another. Re-check loops and separate model calls fall in the same category. For an agent that answers questions one at a time, all of these are discouraged, however strongly accuracy is stressed, because each extra pass multiplies the cost of every answer.